# Memo: one request template for Claude Haiku 5.5 and Claude Fable 5.2

Our Claude API service shortens old messages, which is a history edit. Both models run the prefix check on replayed thinking blocks, so the shared template needs a deliberate `prefix_mismatch_behavior`.

| Setting, edited history | Claude Haiku 5.5 (observed 2026-10-14) | Claude Fable 5.2 (observed 2026-11-25, Claude API) |
|---|---|---|
| `"error"` | 400 | 400 |
| `"drop_block"` | dropped, `prefix_binding_mismatch` | dropped, `prefix_binding_mismatch` |
| unset | `thinking_mismatch_allowed` entry | 400, with or without the beta header |

**Set the field explicitly.** The explicit rows matched and the unset row did not. Claude Fable 5.2 and Claude Mythos 5.2 enforce the check for all accounts and lack the record-only mode that produces `thinking_mismatch_allowed`. Edited requests to them need `"drop_block"`. Past runs on Claude Fable 5.1 prove little, since a 400 there is possible but not certain.

**Pair it with adaptive thinking on Claude Haiku 5.5.** The template can use `drop_block` there only with `thinking: {"type": "adaptive"}`. A request combining `block_binding` with `thinking: {"type": "disabled"}` is rejected with a 400.

**Give the no-thinking route its own template.** Claude Haiku 5.5 allows disabled thinking at effort `high` or below. On that route, omit `block_binding`. Blocks from earlier turns are still checked, so either skip the shortening step or remove thinking blocks from the shortened turn onward. To audit the route, send the preserved-thinking beta header by itself: an edited history was observed to list `thinking_mismatch_allowed` that way.